An agent that should have limited networking yet still be allowed package managers can use a cloud environment in Claude Managed Agents (beta). In Python, pass this `config` to `client.beta.environments.create` along with a name such as `"weather-env"`:

```python
config={
    "type": "cloud",
    "networking": {"type": "limited", "allow_package_managers": True},
}
```

The session then takes two inputs at creation. One is the agent reference, and the other is the new environment's `id`, supplied as `environment_id`.